**Is the website the only way to kick off a Claude Code cloud session?**

The browser is one of four entry points. You can start a Claude Code cloud session, which runs on a cloud VM instead of your machine, from:

- claude.ai/code in a browser
- the Claude mobile app
- the Desktop app, with **Cloud** selected
- your terminal, using the `--cloud` flag:

```bash
claude --cloud
```

Starting and chatting are separate matters. The places where you chat with a cloud session are claude.ai, the mobile app, and the Desktop app. If you launch one from the terminal with `claude --cloud`, you can carry on the conversation in any of those three.